Whether a teacher uploads a science lesson or links it by URL, leaving out standards grounding is treated as the same critical failure. A successful fetch of the linked lesson finishes Step 1 of the workflow and nothing more, so Step 2, named "Ground in standards", still has to follow. This warning is given to Claude by the science reference that the `k12-lesson-differentiation` skill loads, in the GitHub repository anthropics/k12-teacher-skills.